The tools entry `{"type": "agent_toolset_20260401"}` gives an agent in Claude Managed Agents (beta) the pre-built agent toolset. An agent here is the stored configuration that sessions run from, and the entry goes in its `tools` list:

```python
tools=[
    {"type": "agent_toolset_20260401"},
]
```

With this toolset the agent can write code, read files, search the web and more. The toolset has a default permission policy, `always_allow`, and that policy applies unless you configure one yourself.